Storing Security posture activities in a schema other than the Compliance API Activity Feed's own raises the question of where each field ends up. Anthropic's sample detection queries refer to feed fields, for instance `actor.user_id` and `created_at`, so you need to know their counterparts in your stored events. Anthropic publishes such a field mapping for activities kept as events in the Open Cybersecurity Schema Framework, abbreviated OCSF.